**Q: I'm new to running a business and a little nervous about this. If I forgot a quarterly estimated payment, how is the tax-season-organizer skill supposed to tell me about it?**

Specifically, with numbers. The tax-season-organizer skill in Anthropic's small-business plugin tells Claude to name the missed payment with its amount and date instead of giving a vague warning. Its example wording, using the 2025 tax year's Q2 date, is: "Q2 was due June 16 and I don't see a payment against it."

The skill also has Claude present the money on two lines: one for what is late and a separate one for the next scheduled payment. It treats these as two decisions, so they get two figures.